**`kubectl patch secret tunnel-tls` for certificate renewal**

`tunnel-tls`, the Secret that `serverCertSecret` names, holds your own server certificate on a Helm install of a Claude Enterprise MCP tunnel. Patch it from the directory that holds the new `tls.crt` and `tls.key`:

```bash
kubectl -n mcp-tunnel create secret generic tunnel-tls \
  --from-file=tls.crt --from-file=tls.key --dry-run=client -o yaml |
  kubectl -n mcp-tunnel patch secret tunnel-tls --patch-file /dev/stdin
```

Normally the next step is to check the `mcp-proxy` log for a reload. If the pods are in `Init`, delete them so that they restart, and skip that check.